A developer has inherited an old reporting script and wants to see raw data with the smallest possible request before touching the code. The script calls the Claude API's legacy token usage report for Claude Enterprise organizations, and only one query parameter is required: `starting_at`, the inclusive start of the range.

```bash
curl -G https://api.anthropic.com/v1/organizations/analytics/usage_report \
    -H 'anthropic-version: 2026-10-21' \
    -H "Authorization: Bearer $ANTHROPIC_API_KEY" \
    -d 'starting_at=2026-09-01T00:00:00Z'
```

The key needs the `read:analytics` scope. With nothing else set, `bucket_width` defaults to `1d`, each bucket holds one ungrouped total, and `ending_at` defaults to the earlier of now and `starting_at` plus 31 days. If he later rebuilds the script as a new integration, `GET /v1/organizations/analytics/usage` is the endpoint to use instead of this legacy one.